# Troubleshooting: a Claude Code `StopFailure` hook never fires

**Symptom.** You configured a hook on the `StopFailure` event with the matcher `rate_limit, server_error`, and the handler doesn't run for either error.

**Cause.** For most hook events, a matcher built only from letters, digits, `_`, `-`, spaces, `,`, and `|` is read as an exact string, or as several separated by `|` or `,`. Any other character turns it into an unanchored JavaScript regular expression, while `"*"`, `""`, or an omitted matcher fires on everything. `StopFailure` and `FileChanged` are exceptions. Their exact-match set holds only letters, digits, `_`, and `|`. A hyphen, space, or comma keeps the matcher on the regular-expression path, and only `|` separates alternatives.

**Fix.** Join the values with a pipe and no spaces:

```json
{
  "hooks": {
    "StopFailure": [
      {
        "matcher": "rate_limit|server_error",
        "hooks": [{ "type": "command", "command": "/path/to/alert.sh" }]
      }
    ]
  }
}
```

**Check the value.** `StopFailure` filters on error type, such as `rate_limit`, `authentication_failed`, `oauth_org_not_allowed`, `account_on_hold`, `billing_error`, `invalid_request`, `model_not_found`, `server_error`, `max_output_tokens`, `cloud_credential_error`, and `unknown`.

**Check the version.** `cloud_credential_error` is the type to match when cloud credentials fail to load. It requires Claude Code v2.1.267 or later, and v2.1.317 or later for Azure credentials.

**Related case.** A `FileChanged` matcher lists literal filenames to watch, as in `.envrc|.env`. When that event builds its watch list, it doesn't follow the normal matcher rules.